**Where prompts go before your S3 bucket is connected for EFS on Bedrock**

*We're setting up Enterprise Frontier Safeguards on Amazon Bedrock, but our S3 bucket won't be ready until next week. What happens to prompts and responses in the meantime? Is that basically EFS with default storage?*

During that gap, Bedrock keeps copies of your prompts and responses in AWS-managed storage. That arrangement doesn't count as Enterprise Frontier Safeguards (EFS), so don't treat it as a default version of the feature. EFS starts once your own Amazon S3 bucket is connected, even if Bedrock was already showing `enabled`.

Retention can differ while EFS on Bedrock is in beta, so ask AWS for specifics. For Claude Opus 5.6, no bucket is needed if AWS confirms zero data retention is on.